**Build error after switching to `anthropic-java-core`: `AnthropicOkHttpClient` cannot be found**

*What happened.* A team using the Anthropic Java SDK to call the Claude API changed its dependency from `anthropic-java` to `anthropic-java-core`. Code typed against `AnthropicClient` still compiles, but every line that mentions `AnthropicOkHttpClient` fails.

*Cause.* The two names live in different artifacts.

| Artifact | OkHttp dependency | What it exposes |
|---|---|---|
| `anthropic-java-core` | None | Core SDK logic, `AnthropicClient`, `AnthropicClientAsync` and their implementation classes |
| `anthropic-java-client-okhttp` | Yes | `AnthropicOkHttpClient` and `AnthropicOkHttpClientAsync` |
| `anthropic-java` | Depends on both artifacts above | The APIs of both, with no logic of its own |

The classes in the core artifact can work with any HTTP client. The split exists so that a project can replace the default HTTP client without pulling in dependencies it doesn't need, which is why the core artifact alone carries no OkHttp-based client.

*Fix, if the switch was accidental.* Restore `anthropic-java`, which brings back both sets of classes.

*Fix, if the goal was a customized `OkHttpClient`.* The dependency change was the first of three steps, and two remain. Copy the `OkHttpClient` class from `anthropic-java-client-okhttp` into the project and adjust it. Then build the client by constructing `AnthropicClientImpl`, or `AnthropicClientAsyncImpl` for asynchronous code, with that customized class.

*Before finishing the migration.* Check whether the SDK's network options already cover the requirement, since those should be tried ahead of replacing the default client.